# Decision guide: waiting on long QuickDesign CLI jobs

The README of the QuickDesign CLI (`@quickdesign/cli`) says that video generations and Advantage+ batches (16 ad concepts generated in parallel) commonly take 5–15 minutes. No inbound webhook reaches the user's laptop; the CLI only polls. Three approaches are available.

**If the terminal can stay occupied, block in the foreground.** Adding `--wait -o ./out.mp4` makes the CLI poll and download in a single step. The cap is set with `--timeout <ms>`, and in this mode it defaults to 15 minutes for video and 30 minutes for upscale jobs and batches.

**If you want to walk away, start now and resume later.** Launch the job without `--wait`, keep its request id, and come back from the same machine, another terminal or a cron tick:

```bash
JOB=$(quickdesign video generate --provider seedance \
  --image https://cdn/foo.jpg --prompt "..." | jq -r '.request_id')
echo $JOB > /tmp/myjob.id

quickdesign video wait seedance "$JOB" --timeout 1800000 -o ./out.mp4
```

The `wait` command re-polls the BFF (the QuickDesign backend that holds job state), downloads once the result is ready, and prints JSON in the same shape that `--wait` would have produced.

**If you need the shell back but want one command, background it.**

```bash
nohup quickdesign video generate ... --wait -o ./out.mp4 > job.log 2>&1 &
tail -f job.log
```

**If the job is an ad rather than a video,** use the `ad-creator` group. For a single ad, `status <requestId>` checks once and `wait <requestId>` resumes polling. For an Advantage+ batch, `batch-status <batchId>` gives a one-shot check, while `batch-wait <batchId> [--timeout] [-o dir]` resumes polling and downloads every completed concept into the directory.